**Can a Managed Agents setup search a big tool catalog the way my Messages calls do?**

*My prototype uses the tool search tool on `/v1/messages`. I'm considering rebuilding it on Managed Agents and assumed every server tool carries over.*

This one doesn't carry over. The tool search tool, which lets Claude search a catalog of tool definitions and load only the ones it needs, is not available in Managed Agents. It is a feature of the Messages API (`/v1/messages`), where it works on every model. You can therefore switch your prototype between models such as `claude-sonnet-5-5` and `claude-opus-5-5` and keep tool search, but moving it to Managed Agents means giving the tool up. If on-demand tool loading is essential to the design, build on the Messages API.